**Flow directory: the verifiability standard**

The flow directory of a `/claude-api hillclimb` run, `.claude/hillclimb/<flow>/`, holds `report.html`, `narrative.md` and the `vN/` files for each variant of the Claude-powered app. The standard it must meet is that the user can confirm each number behind the recommendation from those files alone, with no chat history. For that reason, any metric that informs the choice of variant goes onto the result rows, into the status table and into the report before the call is made.